A developer's export job saves its place, pauses overnight, and fails with HTTP 410 when it resumes. The job pages through the Claude API's Get Token Usage By Dimension endpoint (`GET /v1/organizations/analytics/usage`). When a response has `has_more` set to true, the job passes the opaque `next_page` cursor as the `page` parameter and keeps every other parameter unchanged. When `has_more` is false, `next_page` is null and the export is done.

```bash
curl -G https://api.anthropic.com/v1/organizations/analytics/usage \
    -H 'anthropic-version: 2026-10-21' \
    -H 'anthropic-beta: analytics-usage-cost-2026-08-24' \
    -H "Authorization: Bearer $ANTHROPIC_API_KEY" \
    -d 'starting_at=2026-09-01T00:00:00Z' \
    -d 'group_by[]=model' \
    -d "page=$NEXT_PAGE"
```

A cursor can expire after the underlying data refreshes. The 410 signals that expiry, and pagination must restart from the first page. This beta endpoint needs a `read:analytics`-scoped key or an Admin API key, and is unavailable to organizations with HIPAA readiness enabled.